A team building a bug-fixing agent on the Claude API cloned old repositories into a sandbox, removed each fix, and added "do not look at the git history" to the prompt. Scores came back suspiciously high.

The eval has leaked its ground truth, meaning the correct answers used for grading. Claude Platform's eval guidance requires that the model under test cannot reach those answers by any route: a file in the sandbox, a checked-out repo, leftover commit history, a grader prompt the model can see, or the open web when the model has search.

The protection has to be structural, because a "don't look" instruction in a prompt is not a defence. Here the team should strip the commit history that contains the fixes, keep answer files outside the sandbox, hide the grader prompt, and make sure any search tool cannot retrieve the solutions.